Lena, a freelance video editor on a Max plan, asked Claude to work through a long sequence of menus in one of her desktop tools. It clicked the wrong item halfway through, and she wants Anthropic to hear about it.

The feature involved is computer use, which lets Claude navigate the screen directly in Cowork and Claude Code within Claude Desktop. It's in beta for Pro, Max, and Ultra plans. Anthropic is sharing it early on purpose, because this kind of capability gets better with real usage. When computer use doesn't work as expected, the in-app feedback button is a way to report the problem, so Lena can describe the misclick there. She can also run the task again, since computer use may struggle with complex multi-step workflows and sometimes needs a second try.